**Seven things to confirm before deploying**

Before a release goes out, five conditions are listed without qualification: every test passes in continuous integration (CI), the code has been reviewed and approved, the release has no known critical bugs, a rollback plan is documented, and the on-call team has been notified. Two more count only where they apply: database migrations have been tested, and feature flags have been configured. Together these seven checks make up the Pre-Deploy section of the `/deploy-checklist` template in the Engineering plugin, which Anthropic publishes in knowledge-work-plugins on GitHub.